**Letting Claude work with websites in a 3P deployment**

An organization that wants Claude to handle web pages during a task or a Code session has a choice of two features in Claude Desktop on third-party (3P). To use the browser a person already has, with its tabs and sign-ins, the feature is the Claude in Chrome extension, offered only when the Enterprise Admin Console manages the organization. To browse in a pane inside the app, the feature is the built-in browser, which stays off until an admin enables it.